**The `if` field on a Claude Code hook handler**

`if` is an optional field on an individual hook handler that narrows tool events further than the group's `matcher`. It takes permission rule syntax and tests the tool name together with the tool's arguments. `"Bash(git *)"` runs the handler when any subcommand of the Bash input matches `git *`, while `"Edit(*.ts)"` runs it only for TypeScript files.

```json
{
  "hooks": {
    "PreToolUse": [
      {
        "matcher": "Bash",
        "hooks": [
          {
            "type": "command",
            "if": "Bash(git *)",
            "command": "/path/to/check-git.sh"
          }
        ]
      }
    ]
  }
}
```